**Two-run gains that disappeared**

Up to 5 tasks out of 57 separated identical runs of one starting configuration on tau2-bench retail, so a score from two runs can flatter a prompt edit. Anthropic saw this twice with Claude Sonnet 5. Both edits reached 79.8% over two runs; on three fresh runs, one fell to 74.3% and the other to 73.7%. The first stayed in as cost-neutral and the second was reverted by `hillclimb`, the Claude API skill's automated configuration search.